Four ways of writing prompts for Claude each have a dedicated lesson on Claude Academy: being clear and direct, being specific, giving a prompt structure with XML tags, and providing examples. A learner looking for them should open the course "Claude with Google Cloud's Vertex AI" and go to its third section, which carries the title "Prompt engineering techniques".